To get the organization, modules, fields or layouts of Zoho CRM through Claude, the relevant tool names are Get_Organization for the organization, Get_Modules and Get_Module for modules, Get_Fields for fields, and Get_Layouts and Get_Layout for layouts. Creating a field has its own tool, Create_Field. All seven belong to the Zoho CRM MCP server listed in the Claude marketplace.